A company that groups income statement expenses by function (COGS, R&D, S&M, G&A) discloses depreciation, amortization and employee benefit costs by nature in its notes. Function is the more common choice for US companies, and the alternative is grouping by nature, meaning materials, labor and depreciation. This guidance on expense classification appears under ASC 220 / IAS 1 in the GAAP presentation requirements of the financial-statements skill, part of Anthropic's finance plugin in anthropics/knowledge-work-plugins.